**Worked example: deploying Claude for Intune to company-owned iPads**

Priya administers Microsoft Intune for a company whose sales team carries company-owned iPads enrolled in Intune. She wants Claude for Intune, the managed version of Claude for iOS, installed on them automatically.

She first checks the basics. The company has an Enterprise plan, she can open the Microsoft Intune admin center, the iPads run iPadOS 18.0 or later, and every salesperson holds a Microsoft Intune license. Anthropic has already enabled Microsoft sign-in for the company's email domain.

Next, a Microsoft Entra tenant admin grants admin consent by opening the following URL, with the tenant ID or domain in place of {organization}:

```
https://login.microsoftonline.com/{organization}/adminconsent?client_id=bb747f0e-002b-4882-9960-916fe00a2b90
```

He selects "Accept" and sees a blank page. That result is expected, and he confirms the consent on the app's Permissions page in the Microsoft Entra admin center.

Priya creates the app-protection policy and assigns it to the team before anyone signs in. She then adds the app in the Microsoft Intune admin center:

1. She selects "Apps", then "iOS/iPadOS" under Platforms.
2. She clicks "+ Create" and picks the App type "iOS store app".
3. She searches for "Claude Intune" and selects it.
4. In App Information, she sets Minimum operating system to iOS 18.
5. Under Assignments, she adds the sales group under Required.
6. She clicks "Next", reviews, and creates the app.

Because the assignment is Required, the app installs automatically. Had she placed the group under Available for enrolled devices, the salespeople would install it from Company Portal. Either user groups or device groups work for the assignment.